# Decision guide: where guidance belongs in a Claude Code plugin

Authors of a Claude Code plugin often have text or rules they want Claude to follow. The right home depends on what the guidance has to do. No component type is compulsory, so pick only those that match a real need and leave the other folders out.

**You want to ship instructions for Claude.** Write a skill, a `SKILL.md` file in its own directory under `skills/`. A `CLAUDE.md` at the plugin root is the wrong choice, because Claude Code doesn't load it. Running `claude plugin validate` on such a plugin produces this warning:

```text
CLAUDE.md at the plugin root is not loaded as project context
```

**You have a rule that must hold every time.** Add a hook rather than a skill. A hook runs something automatically at a point in Claude Code's lifecycle, such as after every file edit, and the plugin's hooks are saved in `hooks/hooks.json`. Blocking edits to protected files is a typical rule of this kind.

**You want something new that users run by name.** Again, write a skill. A command, meaning a single Markdown file the user runs by name, does this too, but commands are the older format and skills supersede them for new work. A skill is run by name in the same way and can also keep supporting files in its directory.

**You already have files in `.claude/commands/`.** This is the case that the plugin's `commands/` folder is kept for: move those files there.

| Need | Component |
|---|---|
| Instructions | Skill |
| Rule that always applies | Hook |
| New action run by name | Skill |
| Files from `.claude/commands/` | Command |